Claude Sonnet 3.5, Claude Sonnet 3.7 and Claude Sonnet 4 (also known as Sonnet 4.0) have all been retired from the Claude API. Both Sonnet 3.5 IDs, `claude-3-5-sonnet-20241022` and `claude-3-5-sonnet-20240620`, retired on October 28, 2025. Sonnet 3.7 (`claude-3-7-sonnet-20250219`) retired on February 19, 2026, and Sonnet 4 (`claude-sonnet-4-20250514`) on June 15, 2026. Amazon Bedrock and Claude Models on Google Cloud (Google managed) set separate schedules. The suggested replacement for each of these versions is `claude-sonnet-5-6`, Claude Sonnet 5.6.